# Configuration review: Design and Slides settings for a 3P rollout

An admin of Claude Desktop on third-party (3P) proposes this MDM configuration, which turns on designs and slide decks, removes a lasting approval, and turns off slide videos.

```json
{
  "artifactsEnabled": true,
  "artifactsDesignEnabled": true,
  "artifactsSlidesEnabled": true,
  "mcpPersistentAlwaysAllowEnabled": false,
  "artifactsEmbeddedVideosEnabled": false
}
```

**On `mcpPersistentAlwaysAllowEnabled`.** Setting it to `false` removes **Allow for this task**, the choice that stops Claude from asking again in a task about the same kind of change to designs and decks. Code changes too, because Claude Desktop offers **Allow for this session** there in place of **Always allow**.

Compare this with how long the choice lasts if it stays. In 20.10192.0 or later, an approval for creating and saving remains with the task through restarts and through the same user's sign-out and sign-in. Deleting the task ends it, as does another person writing in the task. With a sign-in that names no user, such as an API key, signing out ends it too. Upload approvals end no later than when the app quits, and before 20.10192.0 all approvals end by then.

**On `artifactsEmbeddedVideosEnabled`.** With `false`, a slide links to a video instead of playing it. Update devices to Claude Desktop 20.3155.0 or later before shipping this line, since earlier versions don't recognize the key.

Check also whether videos are already blocked. Slides link to videos when `disableNonessentialServices` is `true`, and when an organization on the Enterprise Admin Console is HIPAA-ready. Claude for Government has videos off by default.

**Verdict:** approve once the device update is complete.